Permissions for a short-term API key on Claude Platform on AWS are needed by the IAM principal whose AWS credentials generated the token. That principal must meet the requirements for API key authentication. It needs the same IAM permissions as a principal that signs requests with AWS Signature Version 4 (SigV4), including the STS actions `sts:GetWebIdentityToken` and `sts:TagGetWebIdentityToken`. It also needs `aws-external-anthropic:CallWithBearerToken`, the action that allows API key authentication.